Several prediction markets can concern one underlying question, and a researcher working in Claude may want to find the related ones. Embedding-based similarity is the method that surfaces these related markets in Lukka Prediction Markets Data MCP, the Claude marketplace connector from the digital-asset data company Lukka.